**Code review nit: our GitHub Actions workflow has `if: always()` on the step after `ant apply`. Looks like it commits garbage on failure. Remove it?**

Keep it. `ant apply` can fail partway, after it has already created some Claude API resources, and a partial apply still records those in the lockfile, `claude-lock.json`. The condition makes the commit step run even when the apply step failed, so the record reaches your default branch. A lockfile that never gets there leads the next run to create those resources again, or to refuse if the failed run also updated one.

```yaml
- name: Apply
  run: ant apply --yes .
- name: Commit the lockfile
  if: always()
```

The push in that step also depends on a job permission:

```yaml
permissions:
  contents: write
```